**I'm new to the Claude API's telemetry export. How does a destination record which of our workspaces it applies to?**

A telemetry destination, meaning an OpenTelemetry destination registered for your organization through the beta Telemetry Destinations endpoints, expresses this with the type `BetaTelemetryDestinationWorkspaces`. It says which of the organization's workspaces the destination covers, and it comes in three variants:

- `BetaTelemetryDestinationWorkspacesAll`
- `BetaTelemetryDestinationWorkspacesInclude`
- `BetaTelemetryDestinationWorkspacesExclude`

The `include` and `exclude` kinds of destination each have a workspace list. That list is not part of the destination object, so you read it separately by listing the destination's workspaces.